Some rules that a user writes in a `CLAUDE.md` file would be more reliable as Claude Code hooks. Spotting those rules was the purpose of an announced hook setup, described as "A hook setup that reads your `CLAUDE.md` and points out rules that would be more reliable as hooks." The announcement appeared as a "coming soon" entry in the README of the `claude-code/hooks/` directory in anthropics/claude-code-playground, so it described an upcoming addition.